`block.type == "tool_use"` is the test that a Python SDK check uses to count Claude's tool calls. Given `tool_call_messages`, the Message objects returned by `client.messages.create` that contain a `tool_use` block, the code sums matching blocks and averages them per message:

```python
total_tool_calls = sum(
    len([block for block in msg.content if block.type == "tool_use"])
    for msg in tool_call_messages
)
avg_tools_per_message = (
    total_tool_calls / len(tool_call_messages) if tool_call_messages else 0.0
)
```

The `else 0.0` branch avoids dividing by zero when no tools were called. Working parallel tool use should give a value above 1.0.